A speaker preparing a talk for a local business association wants one figure on what makes owners hold back from AI, and she would like it to come from owners themselves. Anthropic published such a figure with the fall release of Claude for Small Business, its set of connectors and ready-to-run workflows for small companies, which that release brought to 43 workflows with 27 new integrations. Anthropic said that half the owners it surveyed on the spring Claude SMB Tour named data security as their biggest hesitation about using AI. The number is Anthropic's own, drawn from owners on that tour, so she should attribute it that way. Anthropic followed the finding with an account of the product's controls: approval mode by default, existing software permissions that hold, and no training by default on business data on Team and Enterprise plans.